The number rules in amendment A2 of the run1-toml Translation Rulebook (anthropics/code-migration-kit-with-claude-code) govern floats and ints in the TypeScript port of toml 0.10.2. Non-finite floats format exactly as `nan`, `inf` or `-inf`, and no TODO is allowed in place of that. Exponent-form divergences such as `1e-05` versus `0.00001` are accepted with a marker and parity-normalized, meaning evened out in the Python-versus-TypeScript comparison. Int/float dispatch uses `Number.isInteger`, not `isSafeInteger`; integral floats lose ".0", which is accepted and parity-normalized too.